**Q: Paralegal here. How are exhibits tracked in the outline, and where do things like demeanor observations go?**

The `/deposition-prep` outline template, from the litigation-legal plugin in Anthropic's claude-for-legal repository, tracks exhibits in a table with four columns: #, Bates (the document's Bates number), Description and Used in section. The last column ties each exhibit to the part of the outline that uses it.

```markdown
| # | Bates | Description | Used in section |
|---|---|---|---|
```

Demeanor observations belong in a separate part titled "Notes for the attorney." It holds anything the outline doesn't otherwise capture, such as witness demeanor notes and strategic calls to make in the moment.